# Handover Memo: Managing People in Our Claude Platform Workspaces

You are taking over membership for our Claude Platform organization, where workspaces separate our projects. We assign roles in the Claude Console. (Claude Platform on AWS and Claude Models on Google Cloud (Anthropic managed) use the cloud provider's IAM instead.)

**Who needs adding.** Organization users and organization developers must be added explicitly to each workspace we create. Organization admins need no action, because they hold Workspace Admin access everywhere automatically. Finance staff with the organization billing role get Workspace Billing access to all workspaces in the same way. You cannot hand out Workspace Billing manually.

**What each role allows.** Roles are set per workspace, so someone can be a Workspace Admin in one, managing settings and members, and a playground-only Workspace User in another. Workspace Developers and Workspace Limited Developers both create and manage API keys and use the API. Workspace Billing views billing information.

**The Limited Developer role.** In the Console, these members cannot open or start sessions, open memory stores, or manage deployments for Claude Managed Agents. Downloading and deleting files on the Files page is blocked too. The limits help keep people from seeing session content by accident, and they are not a security control. Through an API key or `ant auth login`, the role reaches everything that a Workspace Developer can. The Admin API calls it `workspace_restricted_developer`.

**When someone leaves.** A Claude Code key is a per-user key that Claude Code mints at sign-in in the Claude Code workspace, where the Console offers no manual key creation. It stops working when its owner is removed from that workspace or from the organization. Workspace keys do not behave that way, so review those separately.